The `/process-doc` skill in Anthropic's Operations plugin defines a Markdown template for the standard operating procedure (SOP) it produces. The template opens with a title and a header line:

```markdown
## Process Document: [Process Name]
**Owner:** [Person/Team] | **Last Updated:** [Date] | **Review Cadence:** [Quarterly/Annually]
```

Eight sections follow in order: Purpose, Scope, RACI Matrix (Responsible, Accountable, Consulted, Informed), Process Flow, Detailed Steps, Exceptions and Edge Cases, Metrics, and Related Documents.